**Which `.env` keys does a Zoom Team Chat app use, going by the Zoom plugin for Claude?**

The team-chat skill of the partner-built Zoom plugin, in Anthropic's knowledge-work-plugins repository, lists six standard `.env` keys for a Zoom Team Chat app:

```
ZOOM_CLIENT_ID
ZOOM_CLIENT_SECRET
ZOOM_REDIRECT_URI
ZOOM_BOT_JID
ZOOM_SECRET_TOKEN
ZOOM_VERIFICATION_TOKEN
```

They do not all carry the same requirement. `ZOOM_CLIENT_ID` and `ZOOM_CLIENT_SECRET` are required. `ZOOM_REDIRECT_URI` applies to the OAuth code flow, and `ZOOM_BOT_JID` applies to chatbot flows. `ZOOM_SECRET_TOKEN` is recommended, while `ZOOM_VERIFICATION_TOKEN` is marked legacy only.